**Q: I review tooling for my team. Which files matter when auditing a Claude Code plugin pre-install?**

Open the plugin's details pane with `/plugin` and pick **Open homepage** or **View on GitHub**, found below the install options. When neither link appears, go to the marketplace's repository, which `claude plugin marketplace list` identifies. Locate the plugin's directory and read three things:

- `hooks/hooks.json` holds the command that each hook runs.
- `.mcp.json` gives each server's command or URL.
- `bin/` deserves a read of every file, because Claude Code puts an enabled plugin's `bin/` on the `PATH` of the Bash tool's shell.

The **Will install** summary can't substitute for this, as it reveals a hook's existence and leaves out its command.